An organization may want Anthropic to bill it for the Claude usage it runs inside a partner's software factory platform. If its Claude Platform organization is billed directly by Anthropic, it can link that organization in the partner product, after which Anthropic handles billing for the Claude usage there. This arrangement is called linked billing (beta), and Warp supports it.